A sandbox pod that outlives a dispatcher restart may still be running a turn of its CMA session, so the handoff to its Sandbox fails and the work item is redelivered for as long as the pod exists. The cause is a lost nonce. Each Sandbox, built from the template, owns a nonce Secret that its fetch container reads, and reuse requires the dispatcher to hold that nonce. A restart leaves it with none, and it is not allowed to read Secrets back. This behavior is specific to the `direct` value of `-claim-mode` in `cma-dispatcher` (anthropics/anthropic-cli).